A grant-writing tool stores each draft with the name of the model that wrote it, copied from a constant in the request code. After the team turns on client-side fallback, the beta SDK middleware that resends refused requests to backup models, that column can be wrong: the model that answered isn't always the one requested.

The response holds the right value. In Python, it is `response.model`:

```python
response = client.beta.messages.create(
    model="claude-opus-5-5",
    max_tokens=1024,
    messages=[{"role": "user", "content": "Draft a needs statement for a youth boxing gym."}],
)
print("Served by", response.model)
```

For a streamed draft, the tool calls `stream.get_final_message()` and reads `model` from the message it returns. The response also contains `fallback` blocks, which mark each handover from one model to another. Server-side fallback, where the API performs the retry, reports the answering model and the handovers the same way.